A freelance search consultant named Oksana has two clients with different setups. A dental practice emails her the files it downloaded from Google Search Console. A furniture retailer wants her to look at its search data live. She wonders whether one tool can handle both cases.

Google Search Console by PaidSync.ai, a plugin in the Claude marketplace, can work in either of two ways. Its listing says: "Work from your Search Console exports, or live through the bundled PaidSync connector."

For the dental practice, Oksana takes the first route and works from the Search Console exports that the client sent. For the retailer, she takes the second and works live through the PaidSync connector, which is bundled with the plugin. The two routes are alternatives, so having exports in hand is one way to use the plugin and the connector is the other.